A music festival organizer winds everything down after the last show. One teardown script should shelve both the ticket-help assistant and the whole project area that it lived in, but the script's role can only edit them, and both shelving calls are denied.

On Claude Platform on AWS, workspaces and Claude Managed Agents agents are archived through a `POST .../{id}/archive` route, and that route has an AWS IAM action of its own, separate from the update action. The role needs `aws-external-anthropic:ArchiveAgent` for `POST /v1/agents/{id}/archive` and `aws-external-anthropic:ArchiveWorkspace` for `POST /v1/organizations/workspaces/{id}/archive`.

The two calls are classified differently in CloudTrail. Archiving the workspace is a Management event, meaning a control-plane operation, while archiving the agent is a Data event. Anyone checking the teardown afterward should look for one call of each type.